The Tax or VAT ID field in Claude Team plan signup is optional. It is not visible from the start: the person signing up first enters address information, and the field appears afterward. It shows up only when that address is eligible for tax purposes, so an address that is not eligible produces no Tax or VAT ID field at all.